**`/plugin disable cc-plugin-you-should-know@builtin` in Claude Code**

This command, run at the Claude Code prompt, switches off "You should know", a built-in mod (a plugin shipped inside Claude Code, off by default, requiring v2.1.287 or later) that shows short notes above the prompt input about things you might have missed.

```text
/plugin disable cc-plugin-you-should-know@builtin
```

The **Built-in** tab in `/plugin` offers a way to turn the same plugin off. Another route starts from a note: choose **Dismiss** without opening **Learn more** first, then pick **Turn off suggestions** on the `Dismissed.` line before it clears after 20 seconds.